**Beginner question: why are there three different `content_block_*` events when I stream from Claude? Wouldn't one do?**

Each one marks a different stage in the life of a content block, which is one piece of Claude's reply, such as text or a `tool_use` call. In a Messages API stream, `content_block_start` fires when a new block begins. `content_block_delta` then fires for each token or chunk and delivers an incremental update. `content_block_stop` fires when that block has finished. Together they let you open, fill and close each piece separately.

Using the TypeScript SDK, with `stream` from `client.messages.stream()`:

```typescript
for await (const event of stream) {
  switch (event.type) {
    case "content_block_start":
      console.log(`\n[${event.content_block.type}]`);
      break;
    case "content_block_delta":
      if (event.delta.type === "text_delta") process.stdout.write(event.delta.text);
      break;
    case "content_block_stop":
      console.log("\n[block done]");
      break;
  }
}
```